**`404` for a single project or tag key**

In the Claude Admin API's project tags beta, a `404` on a request for one specific project or tag key means that the API can't find that project or tag key. The fix starts with checking the ID in the request. This case differs from a `404` on every project tags request, which points to the endpoints being unavailable to the caller.